**Q: Streaming in the Anthropic Python SDK: is there a method for it, and what's the return type?**

Yes. The Messages resource has a streaming method, `client.messages.stream(*args)`, which sits next to `client.messages.create` on the SDK's `client` object. Its return value is a stream manager, typed as either `MessageStreamManager[MessageStream]` or `MessageStreamManager[MessageStreamT]`.

```python
manager = client.messages.stream(*args)
# MessageStreamManager[MessageStream] | MessageStreamManager[MessageStreamT]
```

This differs from `client.messages.create(**params)`, whose return type is `Message`. Code that switches from `create` to `stream` therefore receives a `MessageStreamManager` instead of a `Message`, and any type annotations on that variable need to change to match.